**Dividing a long Claude task across context windows**

Some agent tasks are too large for one context window, the span of tokens that Claude can work with at once. Such a task runs as a series of windows, and the first one has a different job from the rest. Give it a prompt of its own. In the opening window, Claude builds a framework: it writes tests and creates setup scripts. The later windows use a second prompt, under which Claude iterates on a todo-list.

The tests come before the work itself. Ask Claude to create them up front and to track them in a structured format, for example a file named `tests.json`. Having this record improves Claude's long-term ability to iterate. The prompt should also remind Claude how much the tests matter, with a sentence such as: "It is unacceptable to remove or edit tests because this could lead to missing or buggy functionality."

Setup scripts are the framework's other part. Encourage Claude to write a script such as `init.sh` that gracefully starts servers and runs the test suites and linters. When Claude continues from a fresh context window, the script prevents it from repeating that work.

Consider an agent that builds a web service over many sessions. In window one it produces `tests.json`, the tests listed there, and `init.sh`. From window two onward it works through todo items, with the script available for starting the server and running the tests and linters.